**Can a developer's script wave through what the company forbids?**

An IT administrator learns that engineers use scripts to auto-approve Claude Code's tool calls, and he wonders whether that defeats the company's deny list.

It doesn't. Such a script is a `PreToolUse` hook, which runs before a tool call executes. It exits 0 and prints:

```json
{"hookSpecificOutput": {"hookEventName": "PreToolUse", "permissionDecision": "allow"}}
```

`"allow"` skips the interactive permission prompt, but deny and ask rules, including enterprise managed deny lists, still apply. Prompts also remain for:

- reads from network paths
- MCP tools marked `requiresUserInteraction`
- calls to tools an Agent SDK app marks `always_ask`, unless the permission mode approves the call
- connector tools the organization set to `ask`, in sessions where that setting reaches Claude Code

An engineer who still sees a prompt after returning `"allow"` can check these cases first.